**Q: One of our members has `amount = null` in the `anthropic_effective_spend_limits` output. So that person has no spending cap at all, correct?**

Not necessarily. In this data source of the Anthropic Terraform provider, a `null` value of `items.amount` means only that no limit applies for that row's `period`. Each period resolves independently, so another period may still cap the member. A `null` on the "daily" row, for example, can sit beside a real limit on the "monthly" row.

When `amount` has a value, it is the effective limit written as a non-negative integer decimal string in the minor unit of the row's `currency`. For USD that unit is cents, so `"5000"` is $50.